**Design note: CAs that the fingerprint command misses on a Claude Enterprise MCP tunnel**

The tunnel check in a Claude Enterprise compromise response compares a list of expected certificate authorities (CAs) with the **Certificates** on an MCP tunnel's page. The printed CA fingerprints alone can leave that list incomplete, since a tunnel's proxy can go on using an old CA that the command never prints.

Records fill most of the gap. After a failed or unfinished CA replacement, or the loss of a CA, the old fingerprint is added from the team's records if some proxy, including one on an added host, might still serve the old server certificate.

The harder case is a CA with no record at all. The allowance for it is narrow. One of the cases for an unprinted CA must apply, a return to the old CA included. The proxy that might still serve the CA must be running. The fingerprint must be absent from the records. If any of these is false, the allowance doesn't apply. If all are true, the unrecorded CA, old or new, explains a single certificate.

Under the allowance, the Owner leaves every certificate on the tunnel unrevoked and contacts the Anthropic account team. Tokens are still checked, and an unknown certificate or token still leads to the compromise response.

Revoking a CA that is still in use has a cost: requests on its installs fail immediately. An Owner can end those failures by adding the CA again, but must never do so when its key could be exposed, which leaves replacement as the remedy.